**Q: I entered the Claude 4 Invite Sweepstakes from Germany, so I figured German law and courts would cover any dispute. Correct?**

The Official Rules of the 2025 Claude 4 Invite Sweepstakes say otherwise. They are governed by, and interpreted under, the laws of the State of California, without giving effect to conflict of law principles. Disputes arising out of or relating to the rules are resolved exclusively in the state or federal courts located in San Francisco, California, and both the entrant and Anthropic submit to the personal and exclusive jurisdiction of those courts. The clause adds that by accessing Anthropic's Services, you waive any claims that may arise under the laws of other jurisdictions.